Auto mode in Claude Code is a permission mode that replaces prompts with an automated check. Every tool call passes through a classifier targeted at blocking three kinds of action: those that are irreversible, those that are destructive, and those aimed outside the user's environment. According to Anthropic, the design balances users' desire not to be interrupted with a system that helps avoid harmful actions.